Adding a repository or plugin to the access Claude has in Slack, then attaching that access where it is needed, are edits to a Bundle, Claude Tag's named set of access for a channel or workspace. They are authorized by `write:claude_tag` on an Enterprise Admin API key. This Claude Tag API scope also detaches Bundles, changes their credentials, domains, and instructions, changes settings, and sets up or removes channels.